**Timeline: Base44's growth and its engineering bottlenecks**

The description of the Base44 session at Code w/ Claude 2026 lays out the company's growth as a sequence. It gives the order of events without calendar dates.

- **Starting point.** Base44 had one engineer.
- **Acquisition.** The company was acquired by Wix.
- **Influx.** Base44 absorbed a wave of new engineers.
- **Output beyond hiring.** The team then shipped faster than any reasonable hiring plan could carry, as the description puts it.

Across this move into hyper-growth, the description says, the team met three different bottlenecks, or constraints on its pace, and Claude Code is what kept it moving through them. One was a people problem: ramping new engineers. Another concerned iteration, where the task was compressing the cycle of running an experiment and validating it. The third was operational: "keeping the lights on as the surface area grew."

One design principle runs along the whole timeline rather than belonging to a single step. The description calls it "elegant simplicity." Under that principle, Base44's architecture, the overall structure of its software, was kept intentionally boring. The stated purpose was to let Claude Code keep up at every step, so the principle is presented as the constant while the bottlenecks differed from one another.